**Q: I'm new to the email agent demo in claude-agent-sdk-demos. How would the chat window know it should show a chart or table?**

The server tells it over the WebSocket. The demo's UI State and Components Specification, a design spec that may not match shipped behavior, defines a server-to-client message called `component_instance`. It means that a component instance has been registered and should be rendered in the chat. Components are React components that display UI state, such as a spending chart or a package list. The TypeScript shape is:

```typescript
{
  type: 'component_instance',
  instance: ComponentInstance,
  sessionId: string
}
```

The `instance` field holds the `ComponentInstance` to render, and `sessionId` is a string sent alongside it.